**Listing endpoints of the email agent demo's UI State system**

`GET /api/ui-states`, `GET /api/ui-state-templates` and `GET /api/component-templates` are the three listing endpoints of the UI State and Components System in the email agent demo (anthropics/claude-agent-sdk-demos). The first lists all UI states, meaning the persistent data behind custom components. The second lists the UI state templates that define data structures and initial values. The third lists component templates.

```
GET /api/ui-states
GET /api/ui-state-templates
GET /api/component-templates
```